**Our finance lead needs to handle payment details and see what we're spending on the Claude API. What should I give her in the Claude Console, and is there anything she won't be able to reach?**

Give her the Billing role. In the Claude Console, it lets her manage billing details and view usage and cost data, which covers both of her needs. The role can also use the playground and view MCP tunnels.

There is an explicit restriction: someone with the Billing role cannot access the Claude Code workspace in your organization. That access is part of the Claude Code User role's permissions. An Admin can make the assignment, since Admins manage users and their role assignments.